Whether a username was present changed which tool Claude Haiku 5.5 (`claude-haiku-5-5`) chose for an order lookup. "I need help looking up an order. My username is jenny76" produced a call to `get_customer_info`, the customer data tool. Without the username, Claude instead used `send_text_to_user` to request one, as the system prompt instructed. Both Claude API requests set `tool_choice={"type": "any"}`, meaning that some tool had to be called; that setting returns a 400 on Claude Opus 5.5, Claude Sonnet 5.5, and Claude Fable 5.1. The runs belong to the Python SMS chatbot in the Claude Cookbook notebook "Tool choice", published May 15, 2024.